**Q: I've just installed regulatory-legal from Anthropic's claude-for-legal repository and I'm new to all this. What do I run first, and what will it want from me?**

Start with the cold-start interview, which is the plugin's first-run setup:

```
/regulatory-legal:cold-start-interview
```

It asks which regulators you watch, connects the folder where your policy documents live, and learns what "material" means to you. From that, it builds a watchlist and indexes your policy library. When it finishes, you have the three things the skill is there to set up: a watchlist, a policy index, and a materiality threshold, which is the bar the plugin later uses to filter regulatory changes.